When her deployment tool fails, Aisha's MCP server returns the entire log as the error, and the one line that explains the failure sits in the middle. In Claude Code, Claude keeps missing it. The cause is how error results are delivered. When a tool call that completes in the foreground returns a result marked `isError: true`, Claude receives the result's text as the tool's error message. Error text longer than about 11,000 characters keeps only its first 5,000 and last 5,000 characters, with a marker between them that says how many characters were removed.

Her key line fell in the removed part. She can shorten the error text to stay under about 11,000 characters, or move the explanation into the first or last 5,000 characters, which survive the trim.